**Uploading builds without releasing them to members**

A release pipeline for an organization-owned Claude Enterprise plugin often needs to store a build, run tests on it, and only then hand it to members. The Plugins API supports this when the plugin is fixed to a selected version. In that state, API uploads and versions arriving from Git synchronization advance the newest-version pointer, `latest_version_id`, yet remain unserved until a person or pipeline selects them. The mechanism behind this upload, test and promote flow is the pin, reported as `served_version_pinned: true`.